The DCF Model Troubleshooting Guide in the dcf-model skill of anthropics/financial-services describes a test for the case selector of a discounted cash flow model, the cell that should contain 1, 2, or 3 to choose a scenario. The test is to change the selector cell manually and verify that the projection values update. The guide lists it among the steps for a consolidation column that is not updating when scenarios are switched.